**`OTEL_*_EXPORTER` selectors with direct export from the Claude apps gateway**

The `OTEL_*_EXPORTER` selectors (`OTEL_METRICS_EXPORTER`, `OTEL_LOGS_EXPORTER`, `OTEL_TRACES_EXPORTER`) switch Claude Code telemetry signals on. The Claude apps gateway pushes them when `telemetry.forward_to` and `listen.public_url` are set. In that case a policy's direct-export endpoint overrides the pushed `<public_url>`, and a selector needs `otlp` only for a signal that no `forward_to` destination enables. Without the push, the policy's `env` block sets enablement, selectors, and protocol itself. Direct export requires Claude Code v2.1.265 or later on developer machines.

```yaml
env:
  OTEL_EXPORTER_OTLP_ENDPOINT: https://otel-collector.example.com:4318
  CLAUDE_CODE_ENABLE_TELEMETRY: "1"
  OTEL_METRICS_EXPORTER: otlp
  OTEL_LOGS_EXPORTER: none
  OTEL_TRACES_EXPORTER: none
  OTEL_EXPORTER_OTLP_PROTOCOL: http/protobuf
```